**Why a failed outcome evaluation shows `OK`**

A span status of `OK` on an outcome evaluation in a Managed Agents session does not mean that the outcome was met. The Claude API marks the OpenTelemetry span `OK` for the results `satisfied`, `needs_revision`, `max_iterations_reached`, and even `failed`. Only `interrupted` differs, and it leaves the status unset. To tell these cases apart, read the attribute `anthropic.session.outcome_evaluation.result` on the `anthropic.session.outcome_evaluation` span instead of relying on the status.